**Comparison: agent development before and with Claude Managed Agents**

Managed Agents is an offering on Anthropic's Claude Platform. In the description of one of its Code w/ Claude 2026 sessions, Anthropic contrasts how developers used to build agents with how the work is divided when they use Managed Agents.

| Area of work | Before, according to Anthropic | With Managed Agents, according to Anthropic |
|---|---|---|
| Secure infrastructure | Took up development cycles | Handled by Managed Agents |
| State management (tracking an agent's progress and context) | Took up development cycles | Handled by Managed Agents |
| Permissioning (setting what an agent may access or do) | Took up development cycles | Handled by Managed Agents |
| Agent loops (the repeated cycle of acting and reading results) | Reworked by developers for every model upgrade | Handled by Managed Agents |

The last row is the only one that Anthropic ties to a recurring event. Its wording is "reworking your agent loops for every model upgrade," so under the earlier approach each move to an upgraded model brought the loop work back. Anthropic treats all four rows as a single layer that Managed Agents now takes on for the developer.

The session that carried this comparison was called "How to get to production faster with Claude Managed Agents." It covered building a production-grade agent and deploying it at scale with Managed Agents on the Claude Platform, and Anthropic's page for the session includes a "Watch recording" option.